"Assist" is one of three pedagogy postures, the settings that divide work between skill and student, in the legal-clinic plugin (anthropics/claude-for-legal); the others are guide and teach. Under assist, the skill produces work product, and students review it and learn by editing. The plugin's `build-guide` skill, where a supervising attorney selects a posture, calls assist "Fastest, least pedagogical" and says it is good for high-volume clinics or when deadlines are tight.